The owner of a small advisory firm is deciding whether to let her team use an AI tool for meeting prep. She asks whether it could sell a position or email a client on its own, and whether it might fill a gap with a plausible return.

The `/pre-meeting` skill in Anthropic's Claude for Financial Advisors plugin lists all three as out of scope. It never places, stages or confirms a trade. It sends nothing to the client: the prep document is for the advisor, and sharing it is the advisor's call, through their normal workflow. It does not invent plan probabilities or performance. A return that a connected system didn't supply reads "— pending [connector]" in the document. These limits fit the plugin's stated division of work, in which Claude gathers and presents information while the advisor makes the recommendation.